Several of Kwame's home-automation scripts post messages to one local port, and he wants each answer from Claude matched to the message that prompted it.

A two-way Claude Code channel suits this. It is an MCP server that pushes events into a session and exposes a reply tool; channels are in research preview, and Team and Enterprise organizations must explicitly enable them. The TypeScript example for Bun numbers every inbound POST:

```ts
let nextId = 1

// inside fetch(req), after the Host/Origin check and the GET /events route
if (req.method !== 'POST') return new Response('POST only', { status: 405 })

const body = await req.text()
const chat_id = String(nextId++)
await mcp.notification({
  method: 'notifications/claude/channel',
  params: {
    content: body,
    meta: { chat_id, path: url.pathname, method: req.method },
  },
})
return new Response('ok')
```

Each `meta` entry becomes an attribute on the `<channel>` tag that Claude sees. Any non-POST request other than `GET /events` gets status 405 before reaching Claude. The `ok` is not proof of processing, because Claude Code doesn't acknowledge notifications.